**A code channel's starting model isn't a stored Claude Tag setting**

A code channel is a Slack channel started from another channel, and its starting model is ignored when the Activity Feed reports whether settings were stored earlier. A reply mode picked by a person in Slack is ignored too, even if reading the channel returns it. The marker involved is `is_virtual`, a name in the `updated_fields` of `ccr_agent_updated` that isn't a setting. It means no stored setting and no attached Bundle preceded the request to the Claude Tag API (beta, Claude Enterprise organizations only).